**Reorganizing file names leaves old resources behind**

Tidying a project by changing `environments/cloud.yaml` to `environments/review.yaml` looks harmless in version control, but `ant apply` in the `ant` CLI (1.30.0 or later) sees one deleted file and one new file. It creates a new Claude API environment and keeps the old one, because deleting a file only triggers a warning. To get rid of the leftover, apply again with `--prune`, which archives the old environment. For a removed skill, pruning means deletion, not archiving.